**New coverage name, need the report and a valuation. Which Skills, what order?**

Research first, then DCF. Among the Claude for Financial Services Skills, start with the initiating coverage research Skill to initiate coverage on the company. It covers business model analysis, competitive positioning, and financial performance review, and it produces an initiation report with an investment recommendation and price target.

Next, use the Discounted Cash Flow (DCF) modeling Skill for valuation. That Skill delivers an Excel DCF model with cash flow projections, a sensitivity analysis, and an executive summary with a valuation range and key drivers. To guarantee that Claude uses it, append "please use DCF skill" to your prompt.

Both Skills are in research preview and available exclusively to Claude for Financial Services users who receive access from the waitlist.